**Q: I navigate by keyboard only. How do I get around a design system in Claude, and why won't Tab land on the component previews?**

A Claude design system (in beta on Pro, Max, Team, and Enterprise plans) opens as a list of sections beside the section you're reading. These keys work:

- Return on a section in the list moves into it.
- Cmd+F6 (Ctrl+F6 on Windows) moves between the list and the section.
- Cmd+Z (Ctrl+Z on Windows) undoes a change when you're not in a text box.

The Tab behavior is a limitation of the previews. Live component previews can't be reached with Tab, so they can't be operated from the keyboard. You can still read each component's name and notes.